**The raw Anthropic Economic Index datasets are still free to get even now that there's a Claude connector, aren't they?**

They are. Anthropic keeps the full Anthropic Economic Index datasets freely available on its website, and the connector in claude.ai sits alongside them. The index measures how AI is actually being used in the economy. The connector is a way to reach that data by asking Claude plain-language questions, without downloading a dataset or writing analysis code, while the full datasets on Anthropic's website remain there for anyone who wants to work with them directly.